**Shipping a library to customers on different clouds**

*I maintain an SDK wrapper that shows which passage of a document Claude relied on. Some users reach Claude through Amazon, some through Google, a few through Microsoft. Which of them can turn this on?*

Users on all three clouds can, provided they are on one of the platforms below. What your wrapper surfaces is Claude's citations feature, and besides the Claude API it is available through the Messages API on:

- **AWS:** Amazon Bedrock, Amazon Bedrock (bedrock-runtime) and Claude Platform on AWS
- **Google Cloud:** Claude Models on Google Cloud (Anthropic managed) and Claude Models on Google Cloud (Google managed)
- **Microsoft:** Microsoft Foundry

Each of these lists citations as Available for all models. Tell your users about one gap: Claude Managed Agents does not support citations.